An internal dashboard at a logistics company needs a table that stores each sign-in rule for automated workloads after an edit. Tomás, who is designing it, keeps discovering columns one at a time.

He can model the table on the `FederationRule` object returned by the Claude API's Update Federation Rule endpoint (`POST /v1/organizations/federation_rules/{federation_rule_id}`). The example 200 response has twenty top-level fields:

- Identity: `id`, `type`, `name`, `description`
- Issuer: `issuer_id`, `issuer_name`
- Matching and minting: `match`, `attributes`, `target`, `oauth_scope`, `token_lifetime_seconds`
- Workspaces: `applies_to_all_workspaces`, `workspace_id`, `workspace_ids`
- Lifecycle: `created_at`, `created_by_actor_id`, `updated_at`, `updated_by_actor_id`, `archived_at`, `archived_by_actor_id`

The grouping is only for convenience. Although `attributes` appears in the response, it is not yet supported in updates, and any non-empty value is rejected with 400. The endpoint requires an OAuth access token with the `org:admin` scope and refuses Admin API keys.